**Worked example: from full onboarding to approved rollup rules**

An accountant working in Claude Code with the TRES Finance plugin has a new entity to set up and explicitly asks for full onboarding. That request is the condition for running `tres-onboarding`, the skill that executes the whole new-entity pipeline.

The pipeline proceeds in order. Wallets are uploaded, a data collection commit runs, balances are validated and reconciliation gaps are addressed. Cost basis follows through `tres-cost-basis`, then contacts for counterparties are exported and imported. Rollup rules, which apply filters to sub-transactions, come last.

In the plugin, finding such rules is the job of `tres-rollup-rules`. It aggregates the entity's sub-transactions by (wallet, asset, platform, direction) and looks for discriminating filters to form candidates.

Before anything is created, it passes every candidate to `tres-rollup-review`, the pre-create quality gate. The review calls `subTransactionRollupRulePreview` with all filters applied to get the exact sub-transaction impact on real transactions. A candidate that matches nothing is flagged as zero-match, and overlap and config problems are flagged too.

The accountant then receives an HTML report and a numbered proposal table and approves some of the proposals. Those rules are created, and by default they are open-ended.

Later, the accountant can list or delete rollup rules with `tres-rollup-rules`, which uses the TRES MCP GraphQL API. Running `tres-rollup-review` standalone gives a review of submitted or existing PENDING rules.